**Q: The peers in my earnings preview trade at wildly different share prices, one near $140 and another near $580. How does S&P Global's template put them on one chart, and how do readers spot my company among all the lines?**

The earnings-preview-beta report template from S&P Global uses a competitor indexed performance chart, a multi-line chart rebased to 100. Rebasing means every price series is divided by its first value and multiplied by 100, so all companies start from the same point. The subject company, the one the report covers, is a solid thick line with `borderWidth: 3`. Competitors are thinner dashed lines with `borderWidth: 1.5` and `borderDash`. That hierarchy makes the subject immediately identifiable. The `createCompPerfChart` helper sets it from an `isSubject` flag:

```js
borderWidth: ds.isSubject ? 3 : 1.5,
borderDash: ds.isSubject ? [] : [4, 2],
```